Running "Check each tunnel" for Claude Enterprise MCP tunnels has a defined entry and exit. You start it when a step of the response sends you there. If an Owner's account could be compromised, you secure that account before anything else, and then you check each active tunnel. Afterward, you resume at the step that sent you. A tunnel that failed the check doesn't go through it a second time.